**With a screen reader running, does Space open a slide in Claude Slides?**

*Space presses buttons fine for me, so I assumed it's also how I enter slides and pick something to comment on.*

Use Return for those. In Claude Slides and Claude Design, you press Return to go into a slide or an artboard, and that stays true with a screen reader. Return is also the key for choosing what to comment on once comment mode, where the next thing you choose gets a comment, is turned on. Buttons are where you have a choice, because either Return or Space presses a button. On a Windows keyboard, Return is the key labeled Enter.